# Design note: what can start work in Claude Tag

Claude Tag adds Claude to a team's Slack workspace as a member. The most visible pattern is a person tagging Claude with a request, but a team that plans only around tagged requests overlooks three other ways that work can begin.

| What starts the work | What Claude does |
|---|---|
| A schedule | Runs a routine |
| Something happening in the channel | Acts on a standing responsibility |
| An untagged message of a kind that you named | Answers the message |

A routine suits work that depends on the calendar, because it runs on a schedule. A standing responsibility is an ongoing duty, and Claude acts on it when something happens in the channel. Answering untagged messages carries a condition: Claude does it for the kinds of messages that you name.

## What the work can consist of

A written reply in a thread is only one possible outcome. Claude can take action directly in the team's tools, and it can do the same in an individual user's own tools. Tools are not a prerequisite for getting started, though. With none connected, Claude can already do useful work in any place where it has been added.

## Applying this to a channel

When deciding how Claude should help in a channel, sort the needs by what starts them. Recurring work points to a routine, work that follows an event in the channel points to a standing responsibility, and a familiar type of question points to naming that kind of untagged message.